A hobbyist is tempted to let Claude loose on his own laptop's screen, with a terminal already open. The README of the Computer Toolset Quickstart, in Anthropic's anthropics/claude-quickstarts repository, warns against this. What is on the screen steers what the model does next, and a focused terminal runs whatever the model types. The quickstart should run against a throwaway desktop inside a sandbox, not against his own.

Its VNC server, the remote-desktop process the driver connects to, runs without a password, so it must stay on localhost. The README's server commands include `-localhost` for that reason. From a container, the port should be published to the host's loopback only:

```bash
-p 127.0.0.1:5900:5900
```

Before pointing the quickstart at anything else, he should read "Running a computer toolset safely" in the SDK's tool helper docs, available for Python and TypeScript.